Pricing, the Claude Platform documentation page at https://platform.claude.com/docs/en/about-claude/pricing, lists Claude prices in full, batch discounts and prompt caching rates among them. For Claude Haiku 4.5, the Batch API takes 50% off both input and output, and a prompt cache read costs $0.10 per million tokens, which is 10% of its $1 base input price. That figure is specific to the model. Cache reads are priced differently elsewhere, for instance 5% of base input on Claude Opus 5.6 and 2.5% on Claude Fable 5.2.